**Question:** I'm building logging with Claude Code hooks. Can I detect when CLAUDE.md gets loaded, and tell which agent an event came from?

**Answer:** Claude Code 2.1.69 (March 5, 2026) covered both needs. It added the `InstructionsLoaded` hook event, which fires when CLAUDE.md or `.claude/rules/*.md` files are loaded into context. Hook events also gained two fields: `agent_id`, for subagents, and `agent_type`, for subagents and for `--agent`.

If you also run status line hook commands, that release gave them a `worktree` field holding the name, path, branch and original repo directory. The field applies when running in a `--worktree` session.